It's launch day, and a paralegal named Jonas opens a ticket: his colleagues have the new Claude with chat and Cowork combined, but his screen looks the same as yesterday. He asks whether he has to install something.

He doesn't. Unified Claude, the Claude Enterprise experience that joins chat and Cowork, has nothing to install. The helpdesk's first step is to ask Jonas to refresh the Claude app. If that doesn't bring up the new experience, the technician checks the setting Chat and Cowork unified in two places: it has to be on for the organization, and it has to be on for Jonas's role. During a staged rollout, people outside the pilot sit in a custom role without it.

Unified Claude also isn't yet available to organizations using zero data retention for Claude Code, the HIPAA-ready configuration, or customer-managed encryption keys.